Two things are printed when the scheduled merchant digest in Anthropic's commerce-agents repository runs: the reply from the agent and the `present_digest` payload. Someone who wants the complete result saved can also have the prompt, text, digest and other components written out together in JSON form. The way to request that is to pass a file name to `run_morning_digest.py` with `--out FILE`. This command saves the result as `digest.json`:

```bash
python merchant-agent/managed-agents/scheduled-digest/run_morning_digest.py --out digest.json
```